Two founders share an office. Priyanka runs a weather-data service and wants other programmers to be able to plug it into their AI applications. Mateo is building an assistant app and wants it to use integrations that other people have already published. They both heard that the Model Context Protocol (MCP) is relevant, but they are unsure whether they need to build the same thing.

They need opposite pieces. A developer builds an MCP server to expose a service to other developers, which is Priyanka's case. A developer builds an MCP client to connect to existing MCP servers, which is Mateo's case. As Claude Academy's course "Building with the Claude API" explains, real-world projects typically implement one or the other, not both, so each founder has a single component to write.